**Getting much longer outputs from a batch**

*We generate very long reports overnight with Claude's Message Batches API and keep hitting the output cap. Is there any way to allow more tokens per response? We use Go.*

There is a beta for that: `output-300k-2026-03-24` raises the ceiling on `max_tokens` to 300,000 for Message Batches, provided the model supports it. Claude Opus 5.6 and Claude Sonnet 5.6 do not. In the Claude Go SDK, name the beta in the `Betas` field of `BetaMessageBatchNewParams`:

```go
params := anthropic.BetaMessageBatchNewParams{
    Betas: []anthropic.AnthropicBeta{"output-300k-2026-03-24"},
    // Requests go here.
}
```

Because this is a beta feature, the batch must be sent through `client.Beta.Messages.Batches`. Build its requests with the beta types as well, namely `BetaMessageBatchNewParamsRequest` and `BetaMessageBatchNewParamsRequestParams`.